**I run a small shop and haven't connected anything yet. I assumed the month-end close in Anthropic's Small Business plugin needs live connections to my accounting tools now that it supports so many. Is that right?**

That assumption is mistaken. The month-end-prep skill in Anthropic's Small Business plugin can read connected sources such as a ledger, Shopify, Ramp, Expensify and a payroll system, but the upload route remains alongside them. Its CSV and statement-upload path still produces a full month-end close. You can provide CSV exports and uploaded statements and get the complete close from those. Uploads also fill gaps for some connected ledgers: MYOB supplies no bank balances, so the bank side comes from a statement upload, and with Zoho Books the P&L and the bank statement arrive as exports.